**Just one marketplace's plugins. How?**

Add the `marketplace_id` query parameter to List Plugins (`GET /v1/organizations/plugins`), the Claude API endpoint that lists Plugins for Claude Enterprise organizations. The response then holds only the Plugins in that plugin marketplace. The value is the marketplace's ID, which starts with the prefix `marketplace_`:

```bash
curl "https://api.anthropic.com/v1/organizations/plugins?marketplace_id=marketplace_01HxQ3v9KpZ2mTn8RwLc4Ys7" \
    -H 'anthropic-version: 2026-10-21' \
    -H "Authorization: Bearer $ANTHROPIC_API_KEY"
```

The parameter is optional. Left out, the call isn't narrowed to any one marketplace.